**Q: We want to approve Claude Code plugins one by one. Can I put individual plugin names in the allowlist?**

No, the allowlist works one level up. In Claude Code, the managed settings `strictKnownMarketplaces` (allowlist) and `blockedMarketplaces` (blocklist) decide which marketplace sources plugins may come from. A marketplace is a catalog of plugins, and its source is the git repository, URL, or local path that Claude Code fetches it from. Both lists match that source, not a plugin's own entry inside the marketplace.

```json
{
  "strictKnownMarketplaces": [
    { "source": "github", "repo": "your-org/approved-plugins" }
  ]
}
```

This entry allows the marketplace in that repository without restricting the entries inside it. To block one plugin, set it to `false` in managed `enabledPlugins`, which blocks it at every scope and hides it.